**Q: I ran `/clear` in Claude Code and "Autocompact is thrashing" came back anyway. I thought clearing always fixed it. What's filling the context?**

Clearing doesn't help if something else keeps filling the window. Run `/context` and compare the `Messages` row with the rows listed above it.

If `Messages` is the largest row, a file or tool output in the new conversation is refilling the window. Have Claude read the file in smaller chunks, run a focused compaction such as `/compact keep only the plan and the diff`, or move the large-file work to a subagent, which has a separate context window.

If the other rows add up to more than `Messages`, what loads at session start leaves too little room to work in. In that case, trim what loads at startup.